**Q: I read that adding tools to MCP sampling was backwards compatible, so my server's existing sampling code should survive an SDK upgrade untouched, right?**

Not necessarily, because the guarantee covers only the wire level. SEP-1577 (Sampling With Tools, created 2025-09-30) let `CreateMessageResult.content` in the Model Context Protocol be either a single content block or an array. To protect older peers, it says `sampling/createMessage` MUST NOT return an array in `CreateMessageResult.content` before spec version Nov 2025.

Your own code is a separate matter. The proposal warned that existing sampling code may break with new SDK releases, since it needs to test whether `content` is an array or a single block and act accordingly. SEP-1577 is a Final historical record, so see the current MCP specification and changelog for authoritative rules.